**An MCP server is still connecting when a resumed Claude Code session calls its tool**

Resuming a session and having Claude use an MCP tool straight away can catch the server in the middle of its first attempt to connect. From v2.1.284, Claude Code holds the call and gives the server time, whereas earlier versions failed the call immediately. Waiting doesn't guarantee success. If the wait runs out with the tool still unavailable, the call's result is `Error: No such tool available: <tool name>`.